**From an empty setup to a first triage report, with a guide**

To get the Sentry triage agent provisioned, scheduled and run once, a user can let Claude Code lead. The walkthrough creates the resources and the schedule, triggers one run, downloads the resulting report, and finishes by asking whether to leave the schedule active. Before it begins, Sentry's Agent Plugin for Claude Code is installed or updated at project scope, with the change noted in `.claude/settings.json`. Running `./start.sh` from `managed-agents/sentry` in the anthropics/claude-quickstarts repository sets all of this in motion.